More personal, more useful and more measurable output was the main gain from automating a weekly sales update at Anthropic, according to the marketer who did it. He ranked that improvement above the time saved, although the manual process had previously cost him hours every Sunday. The marketer is Adam Ward, and he made the claim on August 24, 2026 in his article about using Claude Code to send personalized weekly updates to every sales rep.